**Q: I assumed every Claude API latency experiment meant new timed calls. Can existing logs or old runs ever answer the question?**

They can, for two kinds of change. A change that acts on the shape of traffic can be seen in the logs. A limit can be assessed with a count on recorded runs, since those runs are already there to be counted against it.

Existing data won't do for anything that changes what Claude sees or writes across a task, such as prefetching data into an agent loop or asking for shorter replies between steps. Measuring the latency effect of those changes takes the whole eval, your project's set of quality-checked tasks. Whichever route shows the timing, a change is only called a win once the eval shows quality held and a measurement shows the wait fell.